At a regional plumbing supplier, Gareth spends each morning copying orders into an old desktop inventory program. The program has no interface that other software can call, so the only way in is through its windows and menus. The company's developer says normal integration is impossible.

Computer use on the Claude Platform is meant for this gap. Anthropic describes it this way: "Let Claude see and operate a browser or desktop to automate work in applications that have no API." An API is the programmatic interface that the inventory program lacks. Because computer use works through what is on the screen, the missing API stops being the obstacle. It covers browsers as well as desktops, so it also applies to a web portal without an API. The developer reaches it as one of the capabilities listed with Claude's Messages API.